A real estate listing agent is supposed to click a field, type an address and take a screenshot. Since its upgrade only the click happens, because the loop picks out the first tool call in each response and ignores the rest.

With the `computer_toolset_20260801` toolset, Claude's computer use calls often arrive several to a turn, which is called a batch action. The agent loop must iterate over every `tool_use` block in a response rather than reading only the first.

Order matters too. The application runs the blocks sequentially and stops at the first failure. The blocks that were skipped still get an answer, using this exact text:

```
Not executed: an earlier computer action in this turn failed.
```

If the click on the address field fails, the loop doesn't type or capture the screen. It reports the failure for the click and returns the halt text for the other two blocks.